The Usage and Cost Analytics API added a breakdown by tag on December 16, 2026, in beta for eligible Claude Enterprise organizations. A tag could be something like a cost code. The breakdown applied to both usage and cost, and its scope was wider than projects: it also took in the chats and sessions that sat outside projects.